"Synthesis is done, yet Claude went back to waiting." A chip-design team traced this to its own merge logic. After dropping an empty response, the code joined "Job 7 is still running" and the finished timing report in one block.

The tool is an async tool on the Claude Messages API: a first `tool_result` has `status: "running"`, and the outcome follows later. The API accepts a block with the text of both the first running result and the final result. In that block, however, text saying that the work is still running can lead Claude to call the `wait` tool and not report the outcome. The fix is to send the final result alone, keeping the job ID.

Progress updates, the later results that carry interim output, differ. Words such as "so far" can stay in a merged block, because the API tells Claude a late result's `status`.